A plain "bid" gives an estimator no way to tell whether the manufacturability check was passed or was never run at all. The check compares a customer's request with the plant's capability profile, so without a profile it cannot happen. To keep the two cases apart, a recommendation made with no profile has to declare itself constraint-free. Claude receives this instruction from the `customer-inquiry-intake` skill in the Claude for Manufacturing plugin.